**Code review: a cleanup script that leaves a leaked key behind**

A pull request adds a Python helper for a Claude Managed Agents memory store, which is a workspace-scoped collection of small text files (memories) that persists across sessions. Memory stores are in public beta, and the SDK sets the `agent-memory-2026-07-22` header on these calls automatically. The helper runs after someone finds an API key written into a memory:

```python
mem = client.beta.memory_stores.memories.retrieve(memory_id, memory_store_id=store.id)
client.beta.memory_stores.memories.delete(mem.id, memory_store_id=store.id)
```

**Comment 1: the read shows only the newest state.** `memories.retrieve` always returns the current head. The key may also sit in older snapshots, called memory versions, and those are visible only through `client.beta.memory_stores.memory_versions.*`.

**Comment 2: the delete is unconditional.** An agent could rewrite the file between the read and the delete. Passing `expected_content_sha256` ties the delete to the content hash that the script inspected:

```python
client.beta.memory_stores.memories.delete(
    mem.id,
    memory_store_id=store.id,
    expected_content_sha256=mem.content_sha256,
)
```

**Comment 3: a redaction step is missing.** The remedy for a secret that has already been written has two parts: delete the memory, and redact the affected versions. Redaction exists for leaked secrets, PII and user-deletion requests:

```python
for version_id in affected_version_ids:
    client.beta.memory_stores.memory_versions.redact(version_id, memory_store_id=store.id)
```

Each call empties four fields of that historical version: `content`, `content_sha256`, `content_size_bytes` and `path`. The actor, the timestamps and every other field remain, so the audit trail survives.

**Comment 4: fix the cause.** Memories are returned verbatim into later sessions that mount the store, so credentials, API keys and tokens must never be written there. Move the key to a vault `environment_variable` credential.